Three attempts can lie behind a single Claude API call made from PHP: the original request and as many as two repeats. The Anthropic PHP SDK makes those repeats on its own when the connection fails, when the request times out, or when the status is 408 Request Timeout, 409 Conflict, 429 Too Many Requests or a 5xx server error. A developer who sees a brief server error resolve without any extra code is seeing the SDK's default retries.